**Compliance plan in `subpoena-triage`**

The compliance plan in the `subpoena-triage` skill, from the litigation-legal plugin of Anthropic's claude-for-legal repository, exists because a company often produces some of what is requested even while objecting. It has six parts: the likely scope of production after objections, the custodians and systems to search, the date range, the review protocol, the production format, and the privilege log's format and fields. The review protocol says who reviews for privilege: in-house, outside counsel or contract reviewers. The production format follows the subpoena or a negotiated protocol, with TIFF plus load file, native and PDF as the options named.